# Worked example: listing and then reading an MCP resource

A Model Context Protocol (MCP) client on the 2026-07-28 specification wants a Rust source file from a server. Both requests below are shortened by leaving out the `_meta` request metadata (`io.modelcontextprotocol/protocolVersion`, `io.modelcontextprotocol/clientInfo`, `io.modelcontextprotocol/clientCapabilities`). Real requests MUST include the required `_meta` fields.

Step one is discovery with `resources/list`, which supports pagination and caching. The `cursor` value is optional.

```json
{ "jsonrpc": "2.0", "id": 1, "method": "resources/list", "params": { "cursor": "optional-cursor-value" } }
```

```json
{
  "jsonrpc": "2.0",
  "id": 1,
  "result": {
    "resultType": "complete",
    "resources": [
      {
        "uri": "file:///project/src/main.rs",
        "name": "main.rs",
        "title": "Rust Software Application Main File",
        "description": "Primary application entry point",
        "mimeType": "text/x-rust",
        "icons": [
          {
            "src": "https://example.com/rust-file-icon.png",
            "mimeType": "image/png",
            "sizes": ["48x48"]
          }
        ]
      }
    ],
    "nextCursor": "next-page-cursor",
    "ttlMs": 300000,
    "cacheScope": "public"
  }
}
```

The `resources` array describes one file through its `uri`, `name`, `title`, `description`, `mimeType` and `icons`. The `nextCursor` field points to the next page, while `ttlMs` and `cacheScope` are the caching fields. No file text appears in this entry.

Step two retrieves the text. The client copies the `uri` into the `params` of a `resources/read` request, an operation that also supports caching.

```json
{ "jsonrpc": "2.0", "id": 2, "method": "resources/read", "params": { "uri": "file:///project/src/main.rs" } }
```

```json
{
  "jsonrpc": "2.0",
  "id": 2,
  "result": {
    "resultType": "complete",
    "contents": [
      {
        "uri": "file:///project/src/main.rs",
        "mimeType": "text/x-rust",
        "text": "fn main() {\n    println!(\"Hello world!\");\n}"
      }
    ],
    "ttlMs": 60000,
    "cacheScope": "private"
  }
}
```

Here the array is named `contents`, and its item holds `uri`, `mimeType` and `text`. The caching values differ between the two answers in this example: 300000 and `"public"` for the list, 60000 and `"private"` for the read.